A banker reviewing a workbook on a group of resorts sees a dollar sign in front of the room count and an occupancy figure shown as 0.15. He wants to know how each row ought to look. The datapack-builder skill, part of the investment-banking plugin in Anthropic's financial-services GitHub repository, gives each metric a format according to what it measures.

In real estate and hospitality data packs, rooms and square footage are plain numbers, since they count things. Occupancy and cap rates are percentages, so the occupancy cell should read 15.0% and not 0.15. Three metrics measure money and take currency format: ADR (Average Daily Rate), RevPAR (Revenue per Available Room) and NOI (Net Operating Income). The banker therefore removes the $ from the room count, changes occupancy to a percentage and leaves the $ on ADR, RevPAR and NOI.